**Anchoring the below and above tiers in science**

Students in the below-level version of a science lesson are routed up from something earlier, and students in the above-level extension get a preview of something later. The earlier anchor is a Performance Expectation or disciplinary core idea (DCI) element from a prior grade; the later anchor is a forward Performance Expectation. Claude has to quote each word for word, drawing on Learning Commons Knowledge Graph data or the lesson's materials. Leaving out even one is a critical failure under the `k12-lesson-differentiation` skill in the anthropics/k12-teacher-skills repository.